**Walkthrough: two fields to get right when turning on thinking for Claude Haiku 4.5**

This JSON fragment shows only the model and thinking fields of a Claude API request; the budget value is an arbitrary example.

```json
{
  "model": "claude-haiku-4-5-20251001",
  "thinking": { "type": "enabled", "budget_tokens": 4000 }
}
```

**Field 1: the model.** `claude-haiku-4-5-20251001` names a pinned snapshot, one exact version. Writing `claude-haiku-4-5` on the Claude API reaches that snapshot as well, because the short form is a convenience alias that resolves to it.

The string changes with the platform. Three examples without a date:

| Platform | Model ID |
| :-- | :-- |
| Microsoft Foundry | `claude-haiku-4-5` |
| Claude Platform on AWS | `claude-haiku-4-5` |
| Amazon Bedrock | `anthropic.claude-haiku-4-5` |

The two AWS-related rows differ by the `anthropic.` prefix, so check which service the application calls.

**Field 2: thinking.** Claude Haiku 4.5 uses extended thinking, the manual mode: `thinking.type` is `"enabled"`, and `budget_tokens` carries the budget that the developer picks. Adaptive thinking, where the model decides how much to think, is not what this model uses.

**What is absent.** The fragment sets no effort, because Claude Haiku 4.5 does not support the effort parameter. Effort becomes relevant on Claude Haiku 5.5, the current Haiku model, whose thinking is adaptive and steered by effort. On the Claude API, its default effort is `medium`. A later move to Claude Haiku 5.5 therefore means revisiting the thinking configuration along with the model ID.